**When the list of functions keeps growing**

Hannah maintains a logistics agent written in Python with the Claude Agent SDK. It began with four of her own functions for Claude to call and now has about fifty, covering routing, invoices, customs forms and fleet status. She has been writing code that guesses, from each prompt, which handful to register so that Claude isn't handed all of them at once.

Tool search is the Agent SDK feature for this. When an in-process MCP server of custom tools, built in Python with `create_sdk_mcp_server`, grows to dozens of tools, tool search defers loading them until Claude needs them, so tools load on demand. Hannah can keep all fifty on the server and drop her guessing logic.

Tool search is on by default. If she prints each `ToolUseBlock` from `AssistantMessage` objects, she may see a `ToolSearch` call as Claude loads a deferred tool schema.